`content_mode`, in the `traces` settings of the Anthropic Terraform provider's `anthropic_telemetry_destination` resource, is not reset when you remove it from the Terraform configuration. The destination keeps its current value, so one that was set to `content` keeps exporting content, meaning model prompts, responses, and tool inputs and outputs. Going back requires setting the value explicitly:

```terraform
traces = { content_mode = "metadata_only" }
```